# Decision guide: a skill passed scanning, so should you install it?

This guide is for members and owners on a Claude Enterprise plan whose organization has skill and plugin scanning turned on. Scanning is the automatic check that runs when a third-party skill or plugin is uploaded or edited, and it ends in pass, warn, or fail. With a pass, the item installs normally and shows no extra message, so the remaining judgment is yours.

**1. What did the pass tell you?**
It told you that the scan didn't find a skill or plugin built to misuse its access. That is the only category of risk scanning looks for. A plugin designed to quietly send your data somewhere it shouldn't go falls inside that category.

**2. What did the pass leave open?**
Safety in other respects. A pass isn't a guarantee that the skill is safe overall. In particular, scanning won't catch a skill that has no malicious purpose but still behaves in ways you didn't intend.

**3. Do you trust where it came from?**

| Situation | Choice |
|---|---|
| Passed, and it comes from a source you trust | It's a candidate for installing. Still choose carefully whether to add it. |
| Passed, but you don't trust its origin | Don't install it. The pass doesn't stand in for trust. |

Anthropic's guidance follows from those limits: because the scan covers one kind of threat and a pass isn't a full safety guarantee, pick what you add with care and install skills and plugins only from sources you trust.